Benchling, the R&D platform for biotech, launched three AI assistants powered by Claude: Data Entry Assistant, Notebook Check and SQL Assistant. Anthropic's case study says each one targets a critical pain point in scientific research. Data Entry Assistant structures unstructured data, Notebook Check performs the first review of scientific documentation, and SQL Assistant produces database queries from plain English.